**Q: Need the exact wording Anthropic suggests for when Claude Opus 5.6 leaves points out of written work. And where does it go?**

It goes in the system prompt of your Claude API request, and it reads:

```text
Do not set yourself a word, page or item target. Keep each point tight, but never shorten the work by leaving points out: the reader uses it as the full record and will not re-read the sources, so anything omitted is lost to them. Keep any summary short and let the body run as long as the material needs.
```

The wording removes self-imposed length targets, keeps individual points and the summary brief, and lets the body grow to fit the material. Use it where Claude Opus 5.6 is too terse for detailed work, not everywhere, since it lengthens responses and raises cost. Add it in new conversations only: editing a system prompt mid-conversation can return a 400 error.